**Q: Our edit to a live Sign in with Claude app has been in review for a while. Can users lose access, and would another small edit buy us time?**

Access can narrow, and a second edit won't extend anything. During review of a change to a live app, people can usually still sign in. If 14 days pass without Anthropic's approval, only test users can. The 14-day period doesn't start over when you make another change.

The same test-users-only limit applies if Anthropic declines the change, or if the homepage's hostname contains or imitates `claude` or `anthropic`. Adding, removing, or changing the homepage's hostname triggers it as well. Sign in with Claude is in beta, so these rules can change.